**Some of my Claude Code plugins vanished, and I didn't add or install anything today. The Errors tab says my marketplace "is not in the allowed marketplace list". Don't those rules only matter when adding one?**

They also apply at load time, to marketplaces you already have registered. The two managed settings involved are `strictKnownMarketplaces`, the allowlist of marketplace sources, and `blockedMarketplaces`, the blocklist. If the allowlist doesn't include your marketplace, or the blocklist names it, Claude Code doesn't load one or more of its plugins.

The **Errors** tab of the `/plugin` panel then shows `Marketplace "<name>" is not in the allowed marketplace list` or `Marketplace "<name>" is blocked by enterprise policy`. Both settings belong to your organization's administrator, so that is the person to ask about permitting the marketplace.